**/eval-builder availability and usage**

`/eval-builder`, the Claude Code command that shows which past bugs `/code-review` would have caught, is in beta for eligible Claude subscriptions, according to Anthropic's announcement of December 14, 2026. Using it counts toward the user's usage in two ways: building a test set counts, and running evals counts as well.